The finished equity research initiation report is a 30-50 page .docx document, and it can be compiled only once the research, the financial model, the valuation and the charts from Tasks 1-4 are all complete. Compiling it is the job of Report Assembly, Task 5 of the initiating-coverage skill that Anthropic publishes in the GitHub repository anthropics/financial-services.